**Error lookup: failed requests after turning on async tools**

Use this entry when a Claude Messages API integration began failing once async tools were introduced. In what follows, a running result reports a call that hasn't finished, a late result is delivered later in the conversation, and the wait tool is what Claude calls to wait for running calls.

**Symptom: a 400 error on a request that sets `compaction`.**
Look in `messages` for a running result or a late result. If either is present, compaction on demand is unavailable and the request is rejected. Waiting for the work to finish doesn't help, because the error persists after every async call has ended. Switch to compaction at a token threshold, the `compact_20260112` edit. It is a different mechanism from the `compaction` parameter and is supported.

**Symptom: a 400 error on a request that includes the advisor tool.**
Check the advisor's `model`. Whenever the request contains the wait tool, a running result or a late result, that model must support async tools. Choose one that does, and the advisor tool works normally with async tools.

**Symptom: batch entries come back as `errored`.**
Batch processing doesn't accept async tools. A request inside a batch ends this way if it includes the wait tool or `status`. Send async work as direct Messages API requests.

**Symptom: an attempt to treat a server tool call as async doesn't work.**
Server tools, the MCP connector and programmatic tool calling can appear alongside async tools, but with a limit: their own calls can't be async.